**Five mistaken beliefs about diagnosing preserved-thinking breaks**

Preserved thinking is a Claude API check on models such as Claude Opus 5.5 and Claude Haiku 5.5: a replayed `thinking` block stays valid only if the system prompt, tools and messages before it are unchanged. Diagnosis works from captures, which are saved request bodies. Two scripts read them. `prefix_diff.py` compares consecutive requests, and `drop_block_probe.py` replays them against the first-party Claude API (not Amazon Bedrock or Google Cloud Vertex AI).

**"We need thousands of conversations."** Ten to thirty are enough, and the same set later serves as the test slice for replays. Coverage matters more: where the product has these paths, include a conversation that reaches compaction or truncation, one where a plugin or tool connects mid-session, and one resumed from storage or after a restart.

**"Our code builds the request, so logging there is sufficient."** A gateway, proxy or model router can alter the system prompt, tools or history afterwards. Record requests as they exit that layer.

**"We can scrub user text first."** The check compares bytes, so redaction invalidates the result. Captures hold end users' real conversations unaltered.

**"A diff report is harmless to paste."** The attribution lines of `prefix_diff.py` quote the content that changed, so its output is not safe to share.

**"Then no result can be shared."** The probe's `--json` output can be. It lists request ids, statuses, entries, headers, digests, token counts and file names, with no message content. Search it for a fragment of your API key or token before sending it on.